**Balyasny runs on Anthropic's models, so I assume Anthropic supplies the rest of its AI stack too?**

That assumption is mistaken. Balyasny Asset Management (BAM) does use Anthropic's frontier models, but most of the infrastructure around them is the firm's own work. Chief AI Officer Charlie Flanagan put it this way in an interview Anthropic published on September 17, 2026: "We use Anthropic's frontier models, but most of the infrastructure is built in-house at BAM, including the execution harness, data access, and review controls." Note the word "most": he did not claim that every component is built internally. The three pieces he named as in-house were the harness that executes the work, the access to data, and the controls for review.